The spend limit error on Claude Platform on AWS is an HTTP 400 response, returned when usage reaches a monthly limit that an admin set for the organization or for a workspace. Requests keep failing until 00:00 UTC on the first day of the next month, unless the limit is raised or removed earlier. Reaching the usage tier's own spend cap produces HTTP 429 instead.